**Which system prompt a CI coding job should use**

Fixing lint errors or reviewing diffs in a CI pipeline happens with no one watching, which might suggest that a Claude Agent SDK agent doing it needs a custom system prompt. The kind of work matters more here: these are coding tasks, and Claude Code's prompt is written for that work. Non-coding automation does call for its own prompt, but unattended coding jobs can stay on the `claude_code` preset, set in Python as:

```python
system_prompt={"type": "preset", "preset": "claude_code"}
```